While reviewing who belongs to the design team's group in Claude, Tomasz sees three names from a sister company. He administers only one of his holding company's several Claude organizations, and he wonders whether those people can now get into his.

They can't. In Claude Enterprise, when several organizations share a parent organization, groups are managed at the parent level and propagate to all child organizations. A group's member list may therefore show people from other organizations under the same parent, and appearing in that list doesn't give them access to Tomasz's organization.

The boundary comes from how custom roles work. A custom role assigned to a group grants its capabilities only to group members who are part of that specific organization. Tomasz can assign his custom role to the design group in Organization settings > Groups, and only his own organization's members receive its capabilities.